Recent commits and merged pull requests since the last release are the material that Claude is told to review when it writes a changelog entry for the Claude Agent SDK for Python. The entry takes the form of a new section for the new version, placed at the top of CHANGELOG.md directly after this heading:

```markdown
# Changelog
```

These directions come from the `generate-changelog` command, kept in `.claude/commands/generate-changelog.md` in anthropics/claude-agent-sdk-python.